**My manager thinks leaving Amazon Bedrock for Claude Platform on AWS is a one-line URL swap, since both are "Claude through AWS". True?**

It takes more than that. SigV4, the AWS request signing method, remains supported, but the context you sign with changes. So do these parts of an integration:

- base URL and API format
- model IDs
- SDK client and package
- streaming format
- request headers
- region availability

How many of these hit you depends on your starting point. An integration on `bedrock-mantle` already sends Messages API request bodies and streams with SSE, so it has less to change. One on `bedrock-runtime` (InvokeModel or Converse) also needs its request and response shapes rewritten. Either way, Claude Platform on AWS provisions a new Anthropic organization.